Counting the words in visible replies was how a developer at a recruiting platform predicted spend for a résumé-sorting feature on Claude Sonnet 5. The Claude API's usage numbers show more output than the replies contain, even though the requests say nothing about reasoning. The likely cause is thinking, the reasoning a model does before it answers: thinking tokens are counted in output tokens, and a request with no thinking setting leaves thinking at the model's default.

In Anthropic's August 2026 answer-format test, a 20-issue triage job on Claude Sonnet 5 with no thinking setting in the request, about half of the responses included thinking. That share belongs to that job and model, and another workload may differ. The developer should drop the word-count estimate and price the feature from the output token counts in the responses' usage fields.